**When the provider makes you create an app and copy a client ID**

Certain sign-in providers ask an administrator to create an app first and then copy its client ID. For a Model Context Protocol (MCP) server behind such a provider, the Claude for Government administrator completes that registration in advance, and members then sign in individually through the registered app. On the connector, this corresponds to setting **Authentication** to **OAuth (pre-registered app)**.